**Q: Our team goes through Google Cloud, the Anthropic managed option, and I can't work out how the URL is put together for adding a credential to a vault. Help?**

On Google Cloud (Anthropic managed), you create a Managed Agents vault credential, a beta feature, with a POST request to this URL:

```
https://claude.googleapis.com/v1/projects/$ANTHROPIC_GOOGLE_CLOUD_PROJECT/locations/global/workspaces/$ANTHROPIC_GOOGLE_CLOUD_WORKSPACE_ID/invoke/v1/vaults/$VAULT_ID/credentials
```

Read it in two halves. The first half, on the host `claude.googleapis.com`, carries your project ID, the location `global` and your workspace ID. Then comes `/invoke`, and after it the regular Claude API path, `/v1/vaults/$VAULT_ID/credentials`. Both the project and the workspace are therefore given in the path, and `v1` shows up twice, once in each half.